Getting a Claude Code cloud or Remote Control session in front of another reader begins with reviewing it for anything sensitive. After that review, the user picks a visibility, which is **Team** on Enterprise and Team plans or **Public** on Max, Ultra and Pro plans, then selects **Copy link** and passes the link along. These options open from **Share** at the top of the session.